**Worked Example: Routing a Request That Needs Both Zoom APIs and Zoom MCP**

Consider this request, one of the examples in the "APIs vs MCP Routing" guide of the partner-built Zoom plugin for Claude: "Automate meeting lifecycle, then let agents answer questions from summaries". MCP (Model Context Protocol) is the route through which agents pick and call Zoom tools.

**Step 1: Compare with the single-route examples.** The guide sends "Create meetings nightly and sync metrics to BI" to `zoom-rest-api` alone, and "Let my assistant search meeting content and fetch transcripts" to `zoom-mcp` alone. The request at hand resembles both: lifecycle automation is backend work, and answering questions from summaries is agent work.

**Step 2: Apply the guardrails.** One guardrail forbids sending deterministic backend automation to MCP only, and another forbids sending AI-agent tool discovery tasks to REST only. A third prefers hybrid routing whenever deterministic backend operations and AI-driven interactions are both required. The guide's answer for this request is therefore `zoom-rest-api` plus `zoom-mcp`.

**Step 3: Divide the work.** The decision matrix gives the same pair of skills for high-volume production automation combined with AI assistant workflows. Its instruction is to leave core actions in the APIs and to expose curated tool surfaces through MCP.

**Step 4: Lay out the chain.** Pattern C, the hybrid enterprise AI architecture, orders the skills as follows:

1. `zoom-rest-api` takes provisioning, policy and configuration, and scheduled ingestion jobs.
2. Event ingestion goes to either `zoom-webhooks` or `zoom-websockets`.
3. `zoom-mcp` offers curated higher-level tools to AI Companion or to external agents.